A user steps away from a chat for ten minutes, and the application's next Claude API request, which carries only the new message, returns a 404 error. That outcome fits the lifetime of message threads (beta): expiry should be expected 5 minutes after the most recent stored response, and deletion happens within 1 hour of a thread's last use. The recovery is to resend the entire conversation from the application's own copy and begin a new thread. The value that identifies this case is `thread_not_found` in `error.details.error_code`.